A `session_history` entry in `study-plan.yaml` records one completed study session for the study-plan skill of the law-student plugin in Anthropic's claude-for-legal repository. The skill's sample entry has six fields: `date`, `subject`, `type`, `n_questions`, `score` and `weak_subtopics`, the last of which is a list. The sample's `type` is `bar-prep-mbe`.

```yaml
session_history:
  - date: 2026-05-08
    subject: Evidence
    type: bar-prep-mbe
    n_questions: 10
    score: 6
    weak_subtopics: [hearsay-exceptions, character-evidence]
```